Gardeners using a plant-care app upload pictures of their beds along with years of typed notes. The developer currently splits the notes into small chunks and describes the pictures by hand, and would also like the model to draw a planting diagram in return.

Claude Opus 5 (`claude-opus-5`) removes part of that work. It accepts both text and images as input, so the photos can go in directly. Its context window is 1M tokens, so notes that fit within that size need no chunking.

Two limits shape the reply. Claude Opus 5 produces text only, so the planting plan comes back as written instructions and not as a picture. On the synchronous Messages API, a response can be at most 128K tokens long.